# Rakuten's AI-nization strategy and how it measures results

Rakuten is a Japanese technology company with over 70 businesses spanning e-commerce, travel, fintech, digital content and communications. It has thousands of developers serving millions of customers. According to Anthropic's customer case study on Rakuten, the company uses Claude Code to automate coding tasks and to shorten time to market, meaning the time it takes to deliver a new feature.

That use of Claude Code sits inside a wider strategy that Rakuten calls "AI-nization," which weaves AI throughout its entire business operations. The strategy includes building AI agents and large language models by two routes: using the best open models, and building from the ground up.

## What Rakuten counts as success

Yusuke Kaji, General Manager of AI for Business at Rakuten, set out the yardstick: "Speed and ROI are our key metrics. We measure success by how quickly we can deliver value to customers, not just how fast AI can write code." ROI stands for return on investment. Kaji also said the aim goes beyond handing existing work to a machine: "It's about multiplying what each team can achieve, not just automating existing tasks."

The case study names three more of Rakuten's key metrics:

- innovation velocity
- test coverage
- "AI-nization ratio"

## The reported outcome

On the speed measure, the case study reports that Rakuten's engineering teams using Claude Code saw their average time to market for new features fall from 24 working days to 5 days, a reduction of 79%. The figure tracks delivery of features rather than lines of generated code, which matches the definition of success that Kaji gave.